`interactive_message_actions` and `chat_message.submit` are two webhook events of the Zoom Chatbot API that report user interaction. As the Zoom plugin's Team Chat skill describes them, the first fires when a button is clicked and is used to handle button actions, while the second fires when a form is submitted and is used to process the form data.